**Deciding whether an odd message needs debugging**

A correct answer that exceeds the token budget appears as F3 PASS-SLOW, which is how the baseline behaves on that eval task. A key without access to a research-preview feature triggers `preview unavailable` during a deploy that nonetheless completes. A race in usage capture leaves `?` where token counts belong, without invalidating the result. Temporary API overload shows as `infra: ... (retried N×)` and calls for re-running the affected task. None of the four points to faulty code, according to the CLAUDE.md of Anthropic's StockPilot workshop.